**Is a syntax check enough for Claude Sonnet 5.5 to call a code change verified? And what if nothing can run in my sandbox?**

Not under the verification paragraph recommended for Claude Sonnet 5.5 coding system prompts. That paragraph requires a real check that exercises the change: the project's tests, its type-checker, its build, or the changed command itself. A syntax-only check doesn't count, and neither does a check command that failed to start. If the only obstacle is missing declared dependencies, the model installs them with the project's package manager unless told not to. When no real check can run at all, the paragraph's last sentence applies:

```text
Only if no real check can run here, say which one you did not run and why instead of reporting the change as done.
```